An on-call engineer for a tutoring app is building an alert. She wants a label that explains why a Claude request died while its long context was being condensed, and her service uses both the Messages API and Managed Agents sessions.

OpenTelemetry spans from the Claude API cover half of this. The API emits an `anthropic.compaction` span when it compacts the context, and that span can carry the string attribute `error.type`. It holds the API request's error type if the request failed during the compaction.

The limit is that `error.type` appears only on compaction spans for Messages API requests, the ones whose parent is `anthropic.messages.create`. Compaction spans in Managed Agents sessions, under `anthropic.session.turn`, don't have it. Her alert can group Messages API failures by `error.type`, but it can't rely on that attribute for sessions.